**IAM actions for external encryption keys**

*Claude Platform on AWS, own KMS key. What actions cover the key routes, and what goes in `{id}`?*

Five actions under the `aws-external-anthropic` prefix handle customer-managed encryption key (CMEK) registrations:

| Action | Route |
| --- | --- |
| `RegisterKey` | `POST /v1/organizations/external_keys` |
| `GetKey` | `GET /v1/organizations/external_keys/{id}` |
| `ListKeys` | `GET /v1/organizations/external_keys` |
| `UpdateKey` | `POST /v1/organizations/external_keys/{id}` |
| `DisableKey` | `DELETE /v1/organizations/external_keys/{id}` |

The `{id}` segment is the ARN of the AWS KMS key, URL-encoded. Encode the ARN before placing it in the path for the get, update, and delete requests. The `DELETE` route maps to an action named `DisableKey`, so use that name in your policy.